**What is `removal_started` on my storage status?**

*I spotted this field on one of our Amazon S3 buckets in the Admin API but not on the others. I'm new to Enterprise Frontier Safeguards and don't want to misread it.*

That field comes with the `draining` status, which explains why you see it on one bucket. For a customer-owned Amazon S3 bucket in Enterprise Frontier Safeguards (EFS, in beta), `status.type` is `draining` when no workspace uses the bucket now but at least one did before. In that state `status` also carries `removal_started`, which is `true` once a delete has begun. From that point the Claude Console labels the bucket **Deleting**, meaning Anthropic is finishing the delete and you can't use the destination.